An engineering lead wants the current sprint goal visible while her team works in Claude Code. She doesn't want to cover or alter anything Claude Code already shows, so she's looking for unused space.

A mod, which is a Claude Code plugin with hooks in code, has three render sites that stay empty until a mod fills them. A render site is a place where a mod's `ui.render` hook can draw.

- `Pane`: a sidebar or framed region that appears when the mod calls `$.ui.open`.
- `AbovePrompt`: the band, a strip directly above the prompt input.
- `BesidePrompt`: the space beside the prompt for a short status. It needs Claude Code v2.1.331 or later and, in the terminal, fullscreen rendering.

A mod can also place a row of its own in the transcript. For a one-line goal, she filters on `{ component: 'AbovePrompt' }` and returns the text to draw.